**Tools in the Claude Agent SDK**

Tools are the primary building blocks of execution for an agent made with the Claude Agent SDK. Anthropic's September 29, 2025 article explains that they are prominent in Claude's context window, which makes them the primary actions Claude will consider when deciding how to complete a task. Anthropic therefore advises designing tools consciously to maximize context efficiency and making them the primary actions the agent should take. For its example email agent, it suggests tools like `fetchInbox` or `searchEmails`.